A delivery manager at a logistics company has approval to upgrade a large legacy codebase with AI agents and needs an ordered plan. Anthropic's September 2026 guide "How to prepare for AI-driven code modernization projects" breaks the process into six steps:

1. Define the target, meaning the tech stack and behavior the modernized code must have.
2. Create the certificate, the conditions that changes must meet to be considered correct.
3. Set the promotion policy, the path by which certified changes reach production.
4. Put the prerequisites in place: environment, CI/CD, review capacity and approvals.
5. Build and refine the agentic workflow, a custom Claude Code dynamic workflow that produces the changes.
6. Run the modernization by proving the workflow end to end on a small partition of the codebase, then scaling.

The first four steps come before the workflow is built, and step 5 is built around the first three.